**The `/plugin list` command in Claude Code**

`/plugin list` is a slash command that lists the plugins installed in Claude Code. It was added in version 2.1.163, released on June 4, 2026, together with two filters: `--enabled` narrows the list to enabled plugins, and `--disabled` narrows it to disabled ones.

```
/plugin list
/plugin list --enabled
/plugin list --disabled
```